**`"drop_block"` as an alternative to manual stripping**

`"drop_block"` is a value for `prefix_mismatch_behavior`, found in the Claude API's thinking block binding settings. It makes the API drop the thinking blocks in turns kept after a threshold compaction summary, so the application doesn't have to strip them. The request must also send the `thinking-binding-controls-2026-08-01` beta header. Claude Sonnet 5.5 and Claude Haiku 5.5 have a restriction: the option works there only with `thinking: {"type": "adaptive"}`. Under any other thinking setting on those two models, the developer removes the blocks manually.